At a small agency, Hana manages developer tooling. A colleague asks her to hook Claude Code up to an external service that the team relies on. Hana has recently written several sets of on-demand instructions that worked well, so she starts drafting another one describing the service.

What she has been writing are skills, which give Claude task-specific expertise that loads when a request matches. Her colleague's request is about integration, not knowledge. In Claude Code, MCP servers provide external tools and integrations, and they are a different category entirely from skills.

For the external tool itself, Hana should turn to an MCP server. If the team also has know-how that Claude should apply automatically when the topic is relevant, that part can still be a skill, because Claude Code's customization features can be used at the same time.